**Why listed memories have `null` content**

A memory listed through the Anthropic Terraform provider comes back with `content` set to `null` unless the configuration asks for the text. That is the effect of the default setting, `basic`. Switching to the other allowed value, `full`, brings the content along, with each page of the response capped at 20 items. The setting in question is the `view` argument of the `anthropic_beta_bedrock_memories` data source.

```hcl
data "anthropic_beta_bedrock_memories" "with_content" {
  memory_store_id = "memstore_..."
  view            = "full" # default "basic" returns content as null
}
```